Work on spreadsheets, slides and tasks has matching tools in the plugin that the Claude marketplace lists as Ambiguous. For spreadsheets, the listed names include `add_sheet_column`, `add_sheet_rows`, `add_sheet_tab` and `add_conditional_format`. Slides are represented by `add_slide`. On the task side, `add_task_attachment` and `add_task_comment_reaction` appear. Ambiguous is a workspace for human-AI collaboration, and Sheets is one of the 17 apps that it offers.